Legal research, checking entities, and analysing and editing contracts are the law-firm tasks covered by a skill package available in the Claude marketplace for Polish and EU law. It comes bundled with a connector whose address is mcp.lawtern.com. Connector and skills together make up the Lawtern plugin, and the connector carries the same name, Lawtern. The plugin's listing notes that its output does not amount to legal advice.